**Worked example: putting a Zoom meeting inside a mobile app**

Suppose a developer has installed the partner-built Zoom plugin for Claude from the anthropics/knowledge-work-plugins repository and invokes its `/build-zoom-meeting-app` skill with this request: "I want people to join our Zoom calls from inside my mobile app. I was planning on the Video SDK, with webhooks added just in case."

The skill's instructions have Claude begin with a question rather than a design: does the developer want a Zoom meeting or a custom video session? The developer answers that these are regular Zoom meetings. That answer triggers the skill's second step, which routes a need for actual Zoom meetings to Zoom's Meeting SDK. It also overturns the developer's original plan, since the skill counts using the Video SDK for normal Zoom meeting embeds as a common mistake.

Next, Claude is to pull in the relevant platform references, which in this case concern the developer's mobile platform. The timing matters, because the skill warns against "Skipping platform-specific SDK constraints until too late."

While the join flow is being drafted, the developer suggests placing some resource-management API calls inside it but offers no reason. The skill flags this too: mixing resource-management APIs into the core join flow without reason is on its list of common mistakes.

Webhooks come up at the end. The final step of the workflow says to add webhooks or RTMS, two further Zoom components, only when the use case explicitly needs them. "Just in case" is not an explicit need, so the plan goes ahead without either one.